**Q: Our company has an enormous document archive, and running it all through Claude always looked too expensive. Did Anthropic say anything about batching making that realistic?**

It used almost that exact example. In its October 8, 2024 announcement, Anthropic said the Message Batches API opens up large-scale data processing that was previously less practical or cost-prohibitive. Its illustration was analyzing entire corporate document repositories, which might involve millions of files, and it said such analysis becomes more economically viable with the batching discount. That discount is 50% off standard API calls, for both input and output tokens, on queries processed asynchronously rather than in real time.